**My MCP tunnel says Ready, so it's connected, right?**

*The tunnel's page in claude.ai (Claude Enterprise) shows Ready, yet the connector doesn't work. I took Ready to mean the client was online. Also, a second tunnel says Needs certificate. Does Claude still try that one?*

**Ready** doesn't tell you whether the tunnel client is connected. A tunnel can display that status while the connection is the very thing that's broken, so check the tunnel client's connection on its own as the first step.

As for the second tunnel, no. For as long as its page shows **Needs certificate**, Claude sends that tunnel no requests at all. A connector that depends on it can't work until the tunnel has a certificate.